**Q: Has Stairwell's Claude-based reporting mattered in any high-stakes work?**

According to Anthropic's case study, yes. It says Claude's security reporting capability has proven crucial in Stairwell's work protecting presidential campaigns and critical infrastructure. Security Reporting is the case study's name for Claude transforming raw security data into accessible reports, which help teams quickly understand threats and respond to them. It is one of three uses of Claude on the cybersecurity company's platform, with Threat Analysis and Code Intelligence being the others. The case study does not identify the campaigns or the infrastructure operators involved.